**Keeping a single helper off part of the permitted web**

Sometimes the agent that runs a Claude Managed Agents (beta) multiagent session allows three sites and one helper should use just two of them. The helper does not need a copy of the allow list. Name the unwanted site in `blocked_domains` on the helper's `web_search` or `web_fetch` entry. As an agent in the `predefined_agents` list of `subagents`, it continues under the session agent's `allowed_domains`, minus the hosts it blocks. Setting a block list does not release it from the allow list.